If claude.ai tells you that an address is already added while you are setting up a connector from Claude Code, the step to take is connecting the existing connector. A connector is a remote MCP (Model Context Protocol) server attached to your claude.ai account. This guidance goes with the message `Your claude.ai account already has a connector`, which `claude mcp add --web` prints without ending its run.